Which entry point to use in the Claude Agent SDK (Python) depends on the tools involved. Custom tools bundled by `create_sdk_mcp_server` run as an in-process MCP server, and that server's handshake is handled by a persistent transport, which is what `ClaudeSDKClient` provides. An expense agent with its own `check_policy` tool belongs in that group. A single one-off call that relies on the SDK's built-in tools fits the stateless `query()` function.